**Built-in Python path utilities in a memory tool handler**

`pathlib.Path.resolve()` and `relative_to()` are the Python examples of built-in path security utilities to use when validating paths for the Claude API's memory tool. The first yields a canonical path, and the second checks it against the memory directory:

```python
from pathlib import Path

root = Path("/memories").resolve()
target = Path(requested_path).resolve()
target.relative_to(root)  # fails if target is outside root
```

Handlers written in other languages should use the equivalent utilities that their language provides, and apply them to every path in every command.